**Two ways to point Claude Desktop at your identity provider's endpoints**

Claude Desktop on 3P can find an identity provider's endpoints for Workforce Identity sign-in to Google Cloud's Agent Platform through OIDC discovery or through explicit addresses. For discovery, take the discovery URL, remove `/.well-known/openid-configuration`, and end it with a slash when the discovery document's own issuer value does; the result goes in `issuer`. For explicit addresses, leave the issuer unset and supply both an HTTPS authorization endpoint in `authorizationUrl` and an HTTPS token endpoint in `tokenUrl`. All three are string attributes of `inferenceVertexWorkforceOidc`.